After a timeout, Beatriz types a different question into the chatbot that she built for her accounting firm's analysts. The request that goes out still includes the question that failed.

The failed query stayed in the history. The chat loop of the TypeScript client in the Model Context Protocol (MCP) tutorial "Build an MCP client" (docs version 2026-07-28) prevents this. It notes the length of `this.messages`, the conversation sent to Claude, before calling `processQuery`. If that method throws, the loop restores the saved length, so a follow-up doesn't send the failed query again:

```typescript
const historyLength = this.messages.length;
try {
  const response = await this.processQuery(message);
  console.log("\n" + response);
} catch (e) {
  this.messages.length = historyLength;
  console.log(`\nError: ${e instanceof Error ? e.message : String(e)}`);
}
```

Messages from before the failed query remain, the error is printed, and the loop prompts for the next query.